Passengers planning a trip on a luxury sleeper train chat with a concierge character that runs on Claude and is meant to sound formal and unhurried. Itinerary conversations can run very long, with cabin changes, dining requests and connecting routes. The developer wants the last message to read as if it came from the same concierge as the first.

The matching guardrail in Anthropic's customer support agent guide is increasing output consistency. Its purpose is to prevent Claude from changing style or going out of character, and it applies even during long, complex interactions, which is the kind of conversation this product produces. It is one of the additional steps that strengthen a chatbot's input and output guardrails. Claude can be instructed to represent a brand's tone and values consistently, so the concierge's voice belongs in the prompt.